**Group-level plugin overrides**

Group-level overrides let Claude Enterprise admins control plugin access for the members of a specific group in chat, Cowork, and Claude Code. A group is a collection of organization members, such as a team. Every plugin in the organization's marketplace can have these overrides, and each override takes one of four values: "Available to install," "Installed by default," "Required," or "Not available."